**Saved open tabs of a Code session**

The built-in browser in Claude Desktop on third-party (3P) 20.3155.0 or later keeps a Code session's open tabs on the device, encrypted. The tabs come back when the user opens that session's **Browser** pane again within 7 days. The app keeps them under the default **Keep cookies** setting in the pane's menu, but not after the user selects **Until quit**. It also doesn't keep them in a HIPAA-ready organization on the Enterprise Admin Console.